The Safety Analysis Dataset is one of the populations listed in Section 9.3 (Populations for Analyses) of FDA-Clinical-Protocol-Template.md, an asset of the clinical-trial-protocol skill in anthropics/healthcare. It defines the subset of participants for whom safety analyses will be conducted. As an example of such a subset, the template gives participants who took at least one dose of study intervention.